An auction-listing agent on Claude Fable 5.2 reaches the API three ways: streamed, non-streamed and through a partner cloud. Its developer started writing a separate lost-reasoning check for each response format.

One check covers all three. Under preserved thinking, editing history that was already sent invalidates the later `thinking` blocks. `prefix_diff.py`, a script in the `/claude-api preserved-thinking-migration` workflow, compares consecutive requests and reads only what the agent sent, so the response's shape is irrelevant. Use it as the detector, then confirm and explain its findings with these signals, most reliable first:

1. `input_transformations` in the response body (beta header `thinking-binding-controls-2026-08-01`).
2. The unpublished `anthropic-thinking-prefix-mismatch` header, if present; never depend on it.
3. The 400 text when `prefix_mismatch_behavior` is `"error"`.

Confirmation matters: the diff can miss media bytes behind a URL and can flag edits that the API tolerates.